An engineer who looks after monitoring at a translation bureau is asked to report Claude usage per customer. She wonders where the customer labels will show up and how she will match them to the usage figures. The bureau runs Claude Desktop on a third-party cloud.

With Cowork usage tags, the labels and the usage arrive together. Usage tags are labels, such as client, that people fill in on their Cowork projects, and they are in beta for Claude Desktop on third-party clouds.

The order is simple. First an admin defines the tags with the `usageTags` key in the Claude Desktop configuration. After that, the organization's telemetry collector, the system that gathers its usage data, receives each Cowork project's tag values along with that project's usage. The collector is therefore where she will find a project's client value with its usage.